**Keeping cache hits in a Claude agent loop with a token budget**

Prompt caching reuses prompt prefixes to cut cost and latency, and a budget value that changes on each request breaks any cached prefix holding it. The client has no need to count down: the server adds its own marker of tokens left to every request (a marker that itself differs between requests), and Claude paces against it. So choose the budget at the first request and leave it unmodified afterward. The field to avoid decrementing per request is `task_budget.remaining`, part of the beta task budgets feature of the Messages API (supported models, header `task-budgets-2026-03-13`).